**Default and floor of the memory sync interval**

The memory sync interval of `EnvironmentWorker` (`memory_sync_interval` in Python, `memorySyncIntervalMs` in TypeScript, `MemorySyncInterval` in Go) controls how often a self-hosted Claude Managed Agents (beta) sandbox reconciles its local memory files with the store. Left unset, it is 15 seconds. The smallest allowed interval is 5 seconds. A shorter interval narrows the window during which memory is stale, and the cost is a larger number of memory-store requests.